# Reference card: four ways transcript content comes back incomplete

The Compliance API's local session messages endpoint (Claude Enterprise only) returns transcripts of sessions run on users' machines. Content can be cut, replaced, emptied or refused, and each outcome has its own signal.

| Outcome | Signal | Can a parameter help? |
| --- | --- | --- |
| Cut | `"truncated": true` on a tool block, plus a suffix | Yes, up to the server maximum |
| Replaced | `[<block type> content not shown]` | No |
| Emptied | `provenance.type` is `content_unavailable` | No |
| Refused | 503 Service Unavailable | No |

**Cut.** `tool_use_input_max_bytes` and `tool_result_max_bytes` limit tool blocks to 10,000 bytes unless changed. Use `-1` for the maximum of about 1 MiB per string. Higher numbers are clamped, and `0` produces 400 Bad Request. Cuts fall on a character boundary and end with text like `…[truncated; pass tool_result_max_bytes=-1 for the server max]`. A `text` block has a fixed ceiling of about 1 MiB that no parameter raises, and it is flagged `truncated` there too. The same flag sits on the bracketed explanation that begins marker and client-asserted messages.

**Replaced.** A `content` array holds `text`, `tool_use` and `tool_result` blocks; other block types become the placeholder.

**Emptied.** The message stays, with an empty `content` array and a `provenance.reason`. `oversize` means that one message exceeded the per-message size bound; `not_captured`, `client_aborted` and `retention_elapsed` are other reasons. Count these records as present but unavailable, and accept types and reasons you don't recognize.

**Refused.** When the organization's customer-managed key is unusable, for instance revoked, the request fails with 503. That is why the reserved reason `cmek_key_revoked` is not currently returned; handle it for forward compatibility.